**Error: "Cannot tell whether the resource exists"**

"Cannot tell whether the resource exists" is the kind of error that the Anthropic Terraform provider raises on the Claude API when it manages service accounts, workspace service accounts or federation resources with a login or federation profile lacking `org:admin` access. The API answers "not found", so Terraform can't determine whether they still exist. `terraform plan`, `terraform apply` and `terraform destroy` stop and keep the resources in state. To fix it, give the provider block that manages those resources a credential with `org:admin`, then rerun the command. The credential's user or service account needs the admin organization role.